**Q: I thought Claude's browser use tool could run scripts on a page from the start. Why isn't that offered, and what would come back?**

Script execution belongs to the `javascript_exec` member, which `browser_toolset_20260801` on the Claude API leaves disabled by default. It appears only after you enable it:

```json
{
  "type": "browser_toolset_20260801",
  "configs": {
    "javascript_exec": { "enabled": true }
  }
}
```

A call carries `text` and an optional `tab_id`. Your application runs `text` as JavaScript in the page context and returns the value of the last expression as text. With `text` set to `1 + 2`, for example, the result is the text `3`. Keep the member off unless you need it.